`time_bucket_width` divides results of Claude Platform's Usage and Cost Analytics API (beta) into time intervals of `1m`, `1h` or `1d`. The parameter has no default, and a request that sets it must also set `ending_at`. The API's unit of output is the row, not the bucket. If `time_bucket_width` is left out, every combination of `group_by[]` values becomes a single row that covers the entire requested range.